**`ShoppingAgent`: one-time setup and per-turn work**

`ShoppingAgent`, a class in the `shopping_agent_runtime` package of the anthropics/commerce-agents repository, builds its static prompt and its tool array once. Every turn then involves four kinds of work. It prefetches the profile, the cart and the memory facts; it streams the model; it executes tool calls concurrently through `shopping_agent.executor`; and it yields events that the host application renders. The class runs this loop on the Messages API.